**Letting issuer tokens authenticate as a service account, user or OAuth app**

Tokens from a federation issuer (a registered external identity provider) can authenticate as a service account, a user or an OAuth app when an OIDC federation rule allows it. Rules can also match on token claims or a condition expression. Anyone reading Anthropic's Compliance API activity feed will not find those claim matches or conditions in the creation event, whose type is `platform_federation_rule_created`.

```
GET /v1/compliance/activities?activity_types[]=platform_federation_rule_created
```